`TaskTracker` is a small class that an application defines itself to display Claude's todo progress live with the Python Agent SDK (`claude_agent_sdk`). It stores tasks in a dict keyed by task ID and redraws a progress summary whenever a task is added, updated or deleted. The pattern fits applications that maintain a progress display rather than logging each event. The session needs the task-tracking tools, which are on by default only for Claude Opus 4.7, Claude Sonnet 4.6, Claude Haiku 4.5 and earlier models (Claude Code v2.1.268 and later). Other models require an opt-in.

```python
class TaskTracker:
    def __init__(self):
        self.tasks: dict[str, dict] = {}
        self.pending_creates: dict[str, dict] = {}
```